A student building a study helper sends the same long lecture transcript to the Claude API with each quiz request. She had heard that Claude can reuse its work on repeated content, so she changed nothing in her code and waited for responses to speed up. They did not.

The feature she wants is prompt caching, and she has not yet asked for it. The Claude Academy course "Building with the Claude API" teaches that work done on messages is not cached automatically: the developer manually adds a cache breakpoint, a marker on a specific block in the request. She adds it to the block that holds the transcript:

```json
"cache_control": {"type": "ephemeral"}
```

Claude then caches its work up to and including that block. Follow-up requests use the cache only if the content up to and including the breakpoint is identical.